**Does Anthropic have any training for researchers? And do I get a certificate at the end?**

Yes to the training, no to the credential. Claude Academy offers a course called AI Fluency for Scientists, currently labeled beta. It is a structured program that teaches scientists how to approach their work in an AI-fluent way. The course contains 40 lessons and takes about 3 hours in total. It does not award a completion badge, so what you take away is the practice and the things you build along the way, such as a workspace where Claude already knows your research.